# Design note: tool changes for an agent moving to Claude Opus 5.6

**Scope.** This note covers a Messages API agent that uses computer use, the MCP (Model Context Protocol) connector, and the advisor tool, and that is migrating to Claude Opus 5.6.

**Computer use.** An agent on Claude Opus 5, 4.8, 4.7, 4.6, 4.5, 4.1, or Claude Sonnet 5 moves computer use to the toolset, and its agent loop has to be updated as part of that work. For an agent on Claude Opus 5.5 or Claude Sonnet 5.5, the step is narrower: on Amazon Bedrock, the toolset replaces the `computer_20251124` tool.

**MCP.** Two tasks apply from Claude Opus 5.5, 5, 4.8, 4.7, 4.6, 4.5, 4.1, Claude Sonnet 5.5, and Sonnet 5. Users of the MCP connector pin their MCP tool lists, a feature that is in beta. Any MCP server that the API rejects gets renamed.

**Advisor.** The advisor is the model that a request names for the advisor tool. Coming from Claude Opus 4.8, 4.7, 4.6, or Claude Sonnet 5, pick a supported one and expect the advice to be encrypted. Coming from Claude Sonnet 5.5 or 5.6, find each Sonnet model configured as an advisor or as a fallback and replace it.

**Rollout.** Where one of these edits changes `tools` (`Tools` in C# and Go) or `system` (`system_` in Ruby, `System` in C# and Go), introduce it in conversations that start after the change. Bringing it into a running conversation might mean dropping the failing blocks.